**I never set anything about thinking. Can a thinking block still show up?** *I believed a Claude Messages API response only has one when the request asks for it.*

It can. In Anthropic's tool loop example on `claude-opus-5-6`, each request body has exactly four top-level fields: `model`, `max_tokens`, `tools` and `messages`. Even so, the first response's `content` opens with this block, placed before the `tool_use` block for `get_weather`:

```json
{ "type": "thinking", "thinking": "", "signature": "EosnCkYICxIMMb3L" }
```

Its text is empty. Your parser should be ready for it, and your follow-up request should include it in the `assistant` message, since the block is required during tool use.